Madhav Chavan, co-founder of the education nonprofit Pratham, said: "AI tools like Claude give us a way to reimagine learning for students who do not have access to advanced educational resources." He also said that the Anytime Testing Machine (ATM), Pratham's Claude-powered practice assessment system, "will help children verify and authenticate their knowledge beyond the textbooks." Chavan envisions a system in which students can eventually be tested on any topic, not only what the curriculum prescribes, and receive a credential for what they actually know.